Only the final page text seemed worth sending back, so a book-club app that checks author event pages returned one result for a turn containing `navigate` and `read_page`. The Claude API rejected that request.

The browser use tool (`browser_toolset_20260801`) requires an answer to every call that a model such as `claude-opus-5-6` makes. The next `user` message holds one `tool_result` per `tool_use` block, matched through `tool_use_id` and echoing that block's `toolset_name`. In Python, each result starts like this:

```python
result = {
    "type": "tool_result",
    "tool_use_id": block.id,
    "toolset_name": "browser",
}
```

The app then fills in `content` and appends the result to a list. Two calls mean two results, and three mean three. Calls that failed, or that were skipped after an earlier failure, count too and are answered with `is_error: true`.